Setup happens once and the request happens per ticket in Anthropic's Python example of routing support tickets with Claude. At the top of the script, outside any function, sit `client = anthropic.Anthropic()` and `DEFAULT_MODEL = "claude-haiku-5-5"`, the ID of Claude Haiku 5.5. For each ticket, the function sends the finished prompt under the `user` role, at low effort and with a 2048-token cap. The method that makes this Messages API call is `client.messages.create`:

```python
client.messages.create(
    model=DEFAULT_MODEL,
    max_tokens=2048,
    output_config={"effort": "low"},
    messages=[{"role": "user", "content": classification_prompt}],
)
```